**The appended `ARGUMENTS: <your input>` line in Claude Code skills**

`ARGUMENTS: <your input>` is text that Claude Code adds to the end of a skill's content. It appears when the skill is invoked with arguments but no placeholder in the content receives one. Three kinds of placeholder exist: `$ARGUMENTS`, an indexed form such as `$1`, and a named argument such as `$issue`.